**The `action` object on `action_taken` notices**

`action` is an object inside the `kind` of a compliance review notice when the kind's type is `action_taken`. It identifies the action that Anthropic took. In notices returned by `GET /v1/compliance/review/notices` in the Claude API's beta Compliance API, its `type` is one of three values:

- `warning_letter`: Anthropic emailed the organization a warning.
- `organization_banned`: Anthropic suspended the whole organization.
- `other`: only the notice's `message` names the action.

```json
"kind": {
  "type": "action_taken",
  "action": {
    "type": "warning_letter"
  }
}
```